**Field reference: provider-dependent settings in self-hosted Claude Managed Agents**

The inference provider is the service that answers a self-hosted server's model calls, named by `inference.provider`: `anthropic` (the Claude API), `bedrock`, `vertex`, `foundry`, or `gateway` (your own model gateway). Five settings behave differently depending on that value.

**`inference_geo`** (agent; `inferenceGeo` in Java and PHP, `InferenceGeo` in C# and Go). Pins the region where inference runs. It works only with `anthropic`, and a server on any other provider refuses requests that set it. Agents that already pin a region keep running after a move off `anthropic` and still show the region, but the server ignores it without warning, so first confirm that the new provider runs there.

**`inference.model_fallback`** (server). Set it to `false` and apply the change to allow only the models that agents name. A request that a safety classifier declines then ends the turn with a refusal. Only `anthropic` accepts the setting, so remove it before switching.

**`speed`** (agent; `Speed` in C# and Go). The value `"fast"` requests fast mode. Omit it unless the server accepts fast mode for the model (otherwise saving fails with `fast speed not supported for model`) and the provider serves the model in fast mode (otherwise the agent saves, but turns can fail).

**`fast_supported`** (a model's entry). Fast mode is off by default on `bedrock` and on gateways whose `format` is not `anthropic-messages`. Set this to `true` only when the provider serves fast mode for that model. `vertex` has no fast mode. On `foundry`, setting it on the standard `claude-opus-5-5` model fails every turn for agents that request fast mode.

**`async_tools`** (session creation; `asyncTools` in Java and PHP, `AsyncTools` in C# and Go). Async tools are available with `anthropic`, `bedrock`, `vertex`, and `foundry`. Leave the field out with `gateway` or in AWS GovCloud.